Moving a folder of Claude artifacts relocates everything inside it, yet the nested artifacts and subfolders get no move activities of their own in the Compliance API feed (GET `/v1/compliance/activities`). The move of the folder itself, into, out of or between other folders, by its owner or by someone else, is logged as `claude_artifact_folder_moved`. Making a new folder for artifacts is logged as `claude_artifact_folder_created`.